`client.Messages.Batches.ListAutoPaging` lists Message Batches in the Claude Go SDK. Message Batches are groups of Messages API requests that run asynchronously. The method accepts a context and an `anthropic.MessageBatchListParams` value and returns an auto-paging iterator. `iter.Next()` drives the loop, and `iter.Current()` gives the batch at the present position.

```go
iter := client.Messages.Batches.ListAutoPaging(ctx, anthropic.MessageBatchListParams{Limit: anthropic.Int(20)})
for iter.Next() {
    fmt.Println(iter.Current().ID)
}
if err := iter.Err(); err != nil {
    log.Fatal(err)
}
```